**Time windows in Claude usage and cost reports**

Both endpoints of the Usage and Cost Analytics API, a beta part of Claude Platform, read a window of history set by `starting_at` and `ending_at`. The two values are RFC 3339 timestamps that include a UTC offset, as in `2026-09-01T00:00:00Z`. The window is half-open: the starting instant belongs to it and the ending instant does not.

Two floors limit how far back a window may begin. It cannot start before January 1, 2026, and it cannot start more than 456 days in the past. Its length is capped at 31 days. A caller who omits `ending_at` gets whichever comes first, the present moment or the point 31 days after `starting_at`. Requests that group by claude.ai project or project tag are an exception, with separate limits on the range, the time bucket, and `ending_at`.

A time bucket is a fixed UTC slice of the window, chosen with `time_bucket_width` (`1m`, `1h`, or `1d`). Asking for buckets removes the default end, so `ending_at` becomes mandatory. Minute buckets also shrink the longest permitted window from 31 days to 24 hours.

The API snaps both timestamps downward before it reads any data. With buckets, each end moves back to the start of the UTC bucket that contains it. Without buckets, each end moves back to the hour. Hourly buckets over `2026-09-01T10:43:00Z` to `2026-09-01T15:43:00Z` therefore cover 10:00 to 15:00 UTC. The result gains 43 minutes at the front that the caller did not request and loses the final 43 minutes that the caller did request.